**Agent Proxy and the Vercel credential**

The Agent Proxy is the component that injects the Vercel credential for the Claude Tag Vercel connector. It performs the injection at the network boundary, which lies outside the sandbox. The credential in question is the Vercel access token that an admin entered as **Claude's access token** in the connect form when adding the connector.